A data analyst at an electronics retailer notices that the merchant assistant's configuration leaves one model setting as `None`. He asks whether the assistant's analysis step is therefore switched off, and how to give that step a different model.

The setting is `analysis_model` on `MerchantAgentConfig`, in `merchant_agent/config.py` of Anthropic's anthropics/commerce-agents repository. It names the model that runs the delegate, meaning the second model call; `MerchantAgent`'s built-in delegate is `run_analysis`. A value of `None` does not disable anything. It means `model` is used, the same field from `BaseAgentConfig` that runs the turn loop.

To run the delegate on another model, he gives `analysis_model` a value. To keep it on the conversation's model, he leaves it as `None`. The commerce-architecture skill says to choose such values with your own evals.